**Writing tests for edge cases. What can the tail of a truncated Claude response look like when progress updates are enabled?**

Cover the case where the final block is itself a progress update. These updates are Claude's brief notes for the person watching, returned as thinking blocks on the Messages API under the beta `thinking-display-updates-2026-08-18` with `thinking.display` set to `"updates"`. Ordinarily an update sits right before the tool call that it introduces.

When a response from a supported model such as Claude Fable 5.2 is cut off before it finishes, it can instead end on a progress update stating that it was cut off. Your parser should accept a thinking block with text as the last block. That closing update is possible, not guaranteed.